A cited answer drawn from the web comes at the end of a short sequence. Faced with a request that would benefit from up-to-date information or specialized knowledge, Claude first reasons about whether searching would make its response more accurate. Only if it would does Claude write a targeted query, retrieve relevant results, pull out the key information, and reply with citations to the material it used. Anthropic gave this account on May 7, 2025 for the Anthropic API's web search tool, which then had to be enabled in the request and was available for Claude 3.7 Sonnet, the upgraded Claude 3.5 Sonnet, and Claude 3.5 Haiku.